**Isn't listing the site enough to embed it in my MCP App?**

*I want an editor from another site shown in an iframe within my MCP App. My understanding is that once the origin is in the CSP metadata, Claude will load it. Correct?*

Only half correct. In `_meta.ui.csp`, the content security policy declaration for an MCP App's `ui://` resource, `frameDomains` is the field for origins that the app embeds in an `<iframe>`:

```json
{
  "_meta": {
    "ui": {
      "csp": {
        "frameDomains": ["https://editor.example.com"]
      }
    }
  }
}
```

Declaring the origin is required, because Claude blocks external origins by default, but the declaration isn't sufficient. Claude also has to allow those origins for your connector. Both conditions must be met: your resource lists the origin in `frameDomains`, and Claude allows it for the connector.